Comparing a product's last week of sales with its last four weeks reveals more than either figure does alone. For that reason Claude is told to divide units sold over the past 7 days by 7, divide units sold over the past 28 days by 28, and keep both results for each item without picking a winner. These daily rates are called 7-day velocity and 28-day velocity. The instruction comes from the inventory-planner skill in the small-business plugin that Anthropic publishes in its anthropics/knowledge-work-plugins repository on GitHub.